Every request from a property manager's leasing assistant carries the company's entire rulebook, pasted into its instructions. The developer who maintains it suspects this is costly and wants a comparable example to study before changing anything.

The Claude Cookbook guide "Cost Optimization on the Claude API" starts from a similar design. Its example is a claims adjuster agent for Acme Insurance, a fictional auto insurer, and that agent's system prompt does three jobs. It assigns the agent's persona, it specifies the desired response shape, and it embeds a full underwriting manual of about 12K tokens, loaded from `assets/policy_manual.md`.

Because the manual sits in the system prompt, it belongs to the agent's prefix, meaning the system prompt and tool schema that are in place before any user turn. The Python notebook weighs that prefix with `count_tokens`, giving the developer a pattern for sizing his own rulebook.